**A new AWS account gets 403 from Bedrock through Claude apps gateway**

On an account that is new to Claude on Amazon Bedrock, requests relayed by Claude apps gateway can be denied even when the task role's IAM policy is complete. Two account-level causes explain it. The account's very first invoke triggers an AWS Marketplace subscription automatically, and calls fail until it finishes. The account may also not have sent Anthropic's one-time use case form, which is found in the Bedrock console under Model catalog. Submit the form, and after a fresh submission or a first invoke try again in a few minutes. Both cases surface as `403 AccessDeniedException`.